An A/B experiment in a travel-expense categorizer picks a random reasoning level for each request, even within one conversation. Prompt-cache reads on the Claude API have turned erratic since launch.

Any change to `thinking` or to top-level `effort` invalidates the messages cache, the tier that holds conversation history. On models that render the thinking configuration ahead of tools and system, the change invalidates the tools and system caches as well, so the damage beyond messages is model-specific.

Pin thinking and effort settings per route rather than varying them per request. For the experiment, that means one route per variant, each with fixed settings, and a conversation that stays on its route. Some models, including Claude Opus 5.6 and Claude Sonnet 5.6, accept a cache-preserving effort change through a system message inside `messages[]`, behind the `mid-conversation-output-config-2026-07-01` beta.